**`created_at` on a Compliance API local session**

`created_at` is the timestamp of a local session's first retained inference call in the Claude Compliance API, formatted as RFC 3339 in UTC, for example `2026-07-09T14:02:11Z`. If the session's activity spans the child organization's retention boundary, the point before which calls have aged out, the older calls are no longer reflected. The field then gives the time of the earliest call still retained, which is always strictly after the boundary and never the boundary itself.